A chemist at a paint manufacturer notices that her Cowork session has carried the wrong product line's code for three weeks, and she corrects it. The developer of the R&D cost tracker reruns the report, expecting those three weeks to shift over, and they don't.

That result matches how a Usage and Cost Analytics API report with chat and session tags treats history. These tags label chats, Claude Code sessions and Cowork sessions outside claude.ai projects, and earlier usage keeps its value if someone later changes the tag. It also keeps its value if the chat or session is moved into or out of a project. Some older usage is an exception after a move.

Retagging won't reassign the chemist's three weeks, so the tracker has to handle that correction on its own side. These reports are in beta for eligible Claude Enterprise organizations.